**Finding keys, access control, and Claude Code usage on Claude Platform on AWS**

To manage an API key for Claude Platform on AWS, open the AWS Console and go to **Claude Platform on AWS → API keys**. To control who has access, use AWS IAM. To see Claude Code usage, look at **Usage** in the Claude Console. These locations stand in for three Claude Console pages that this platform doesn't offer: **API keys**, **Members**, and **Claude Code**.